**Q: How do I archive a Managed Agents deployment through the Claude API? What's the route?**

Send a `POST` request to `/v1/deployments/{deployment_id}/archive`. The route is part of the Managed Agents beta in the Claude API. It has a single path parameter, `deployment_id`, a string that carries the unique identifier of the deployment you want archived. A deployment is a configured instance of an agent, bound to what the agent needs to run autonomously.

For a deployment whose ID is `depl_011CZkZcDH3vPqd7xnEfwTai`, the request line becomes:

```
POST /v1/deployments/depl_011CZkZcDH3vPqd7xnEfwTai/archive
```

The value in the path is the deployment's own ID, not the ID of the agent that the deployment binds.